**Flagged shell commands in Manual mode**

A flagged shell command is one that the model provider's safety review objects to. In a Claude tab session in **Manual** mode, on an LLM gateway deployment of Claude Desktop 19.28495.1 or later, such a command doesn't run. Nobody is asked to approve it, so the user gets no prompt through which to allow it. A flag differs from a missing verdict, the provider's decision on an action: a command that receives no verdict at all usually runs.